**Why a rotated OAuth token can carry the old expiry**

A new OAuth access token inherits the previous token's expiry if the expiry is left untouched during rotation. In the Anthropic Terraform provider's `anthropic_beta_vault_credential` resource, the fix is to update the expiry time together with `access_token_wo`, using the new token's own expiry. That time is written as an RFC 3339 timestamp, has to lie in the future, and goes in `auth.mcp_oauth.expires_at`.

```terraform
mcp_oauth = {
  access_token_wo         = "new_example_access_token"
  access_token_wo_version = 2
  expires_at              = "2031-01-01T00:00:00Z" # new token's expiry
}
```